Browsing the catalog of stays, flights and experiences, and using the widgets in the merchant portal, require no API key in ACME Travel, the travel demo of Anthropic's anthropics/commerce-agents repository. Chatting is the part that does require one. For chat to work, the repo-root `.env` file or the environment has to supply `ANTHROPIC_API_KEY`.